Some Zoom meetings need more than the basic join values, and the situation decides which extra string is passed. Starting as host calls for the host's ZAK token, sent as `zak`. Registration calls for the registrant token, sent as `tk`. A webinar needs the user's email in `userEmail`. When a meeting password is set, it goes in `password`, and the Zoom plugin's Component View skill (in anthropics/knowledge-work-plugins) warns that this name is lowercase. These four authentication parameters belong to `client.join()` in the Zoom Meeting SDK Web Component View.

```javascript
await client.join({ signature, sdkKey, meetingNumber, userName, zak });
```